**Q: Porting a Python prototype to Go and TypeScript. `memory_stores.create` isn't spelled that way there. What are the names?**

Only the naming style changes. Here is the Python call that creates a memory store, the Claude Managed Agents object that keeps small text documents across sessions:

```python
store = client.beta.memory_stores.create(
    name="User Preferences",
    description="Per-user preferences and project context.",
)
print(store.id)  # memstore_01Hx...
```

The TypeScript equivalent is `client.beta.memoryStores.create({...})`, and the Go equivalent is `client.Beta.MemoryStores.New(ctx, ...)`. The `store.id` value is a `memstore_...` ID. Memory stores are in public beta under the `agent-memory-2026-07-22` header, and adding `managed-agents-2026-04-01` alongside it on a memory store request returns a 400.